**Local storage, with model calls still going to a provider**

Keeping agent records on a company's own systems did not remove the model provider from the picture. In the deployment that Anthropic launched on November 12, 2026, the customer held its agents, its sessions, and their history, while the server forwarded model requests to a provider of the customer's choosing. Without a different choice, those requests went to Anthropic. This arrangement describes self-hosted Claude Managed Agents.